IAM permissions come into play at the second step of linking an AWS account or Google Cloud project in Anthropic's Verification Portal, a process for platforms that send user profile IDs to Amazon Bedrock or Claude Models on Google Cloud (Google managed). Once the link has been started, a person able to manage IAM in that account or project carries out the instructions the portal provides. Whoever started the link then goes back to the portal and completes the verification. The process ends when the account or project appears as **Linked**.